A campaign's blog post, landing page, emails and ads should carry one message. When drafting them with Claude in Claude Cowork, that consistency comes from having every asset draw on the same campaign brief. The way to get it is to name all the assets together in one prompt, which Claude Academy sums up as asking for every piece in one prompt.